`agent.surface`, `agent.vendor`, `agent.selected_model`, `office.platform`, and `office.version` describe where a turn ran. They appear on `agent.query`, the per-turn root span that the Claude for M365 add-in sends to a custom OpenTelemetry collector on Claude Enterprise and direct-provider deployments. `agent.surface` is `sheet`, `doc`, `slide`, or `mail`. `agent.vendor` is `m`, for Microsoft. `agent.selected_model` gives the model selected for the session. `office.platform` is `PC`, `Mac`, `OfficeOnline`, `iOS`, `Android`, or `Universal`, and `office.version` holds the Office build number.